"Please be brief" has been pasted into every prompt of a parking-garage kiosk assistant, because drivers will not wait for long replies. The assistant calls Claude through Amazon Bedrock (bedrock-runtime). A dedicated control exists: effort, which sets how many tokens Claude spends on a response. The `low` level suits simple or speed-sensitive tasks and is passed as `output_config.effort` on the request.

On Amazon Bedrock (bedrock-runtime), effort is listed for the Messages API alone, with no Managed Agents entry. The supported models are Claude Fable 5.2, Fable 5.1 and Fable 5; Claude Mythos 5.2 and Mythos 5.1; Claude Opus 5.6, 5.5, 5, 4.8, 4.7, 4.6 and 4.5; Claude Sonnet 5.6, 5.5, 5 and 4.6; and Claude Haiku 5.5. Claude Mythos 5 is absent from that list.